A service account in the Claude API is a named, non-human workload identity that exists within an organization. Workload identity federation rules target it. The service account is a pure identity, consisting of a name plus the organization it belongs to. Authorization lives on whatever references the service account, namely the federation rules. Service accounts are created with `POST /v1/organizations/service_accounts` and represented by the `ServiceAccount` object.